"AI Fluency for pK–12 educators" on Claude Academy asks learners to draft personal ethical commitments and an AI value document, grounded in their own values. In the final part, "Putting it all together," they run a complete end-to-end 4D workflow on a real task from their own work. The term 4D refers to the framework's four competencies: Delegation, Description, Discernment and Diligence.